**`bin/` and `PATH` order in Claude Code plugins**

The `bin/` directory at a Claude Code plugin's root is added to the `PATH` of the Bash tool's shell while the plugin is enabled, and it's placed after the user's own `PATH` entries. As a result, a plugin can't shadow `git`, `ls`, or another system command. If a plugin ships a file named `bin/git`, the `git` already on the user's `PATH` is the one that runs.